Noor, a long-time zsh user, deleted half a carefully written prompt in Claude Code and reached for her usual shell undo. She also remembered a warning about the conversation filling up that used to appear early in long sessions, then started appearing later.

Both observations trace to July 2025 releases of Claude Code. Version 1.0.45 (July 10, 2025) changed prompt input undo to Ctrl+_, matching zsh's undo shortcut. The change was made to avoid breaking existing Ctrl+U behavior, so from that release Ctrl+_ was the undo key in the prompt input, and Noor's zsh habit carried over.

The later warning came from version 1.0.51 (July 11, 2025), which increased the auto-compact warning threshold from 60% to 80%. That warning concerns automatic compaction of the conversation.